**AWS, Google Cloud, and Azure marketplace billing: refused early or refused later**

Marketplace billing through AWS, Google Cloud, or Azure makes a Claude organization ineligible to pay for an app's requests under Linked billing, the beta Claude Platform OAuth feature. The refusal arrives at one of two points: when the organization tries to link your app, or on each Claude API request that you bill to it. Because the second outcome is possible, a finished link is no evidence that such a customer can be charged.